A senior litigator has spent twenty years refining how her firm's letters read, and she doesn't want machine-written drafts that sound like a stranger wrote them. Eve Legal, an AI-native platform for plaintiff-side law firms, handles this by working from the firm's own material. Firms hand Eve their document templates, because Eve's drafts must sound like the firm wrote them. In Anthropic's case study, Eve's Co-founder and Chief Product Officer Matt Noe credited the models for the match: "We found Claude models, in particular Opus, really give us the style adherence of the law firm." He added, "It's very personalized to the lawyer's style of writing." At the time, Claude Opus 4.8 was Eve's production default for its most complex work, and Claude drafted demand letters in each firm's house style.